A chess fan is drawing a board in a Claude Code pane and has settled on one grid element for the terminal. He expected to hand it a nested array and is unsure what it wants.

The `Raster` element in a Claude Code mod takes four props. `key` identifies it, `columns` and `rows` give its size, and `cells` is a base64 string holding every cell. Inside that string each cell is three numbers in order: the character's code point, the character's color, and the background color.

```javascript
Raster({ key: 'board', columns: 8, rows: 8, cells: packedCells })
```

Here `packedCells` is his base64 string covering all 64 squares. Every character he chooses for a piece or an empty square has to be one cell wide. `Raster` is available in the terminal only, so his hook checks `e.surface` and draws text in other apps.